**Q: I've been posting for a while and honestly can't tell what's working. Can the Antwork plugin for Claude show me how my posts perform?**

The `antwork-analytics` skill in the Antwork social-media plugin is built for that. Its description says to use it when you want to understand how your social content is performing through Antwork. The tasks it lists include pulling engagement metrics, ranking top posts, spotting per-platform trends and comparing time periods. You could ask, for example, which of your posts ranked highest, whether one network is trending differently from another, or how this month compares with last month.